**Q: A server I used to see in the MCP Registry API results has vanished, and I heard its author deleted it. Is there any way to look up its entry now?**

Yes. When a publisher deletes a server from the MCP Registry, the server gets the status `deleted`. Servers with that status are hidden from the default API listings, which explains why it disappeared from your results. You can still retrieve it by using:

```
include_deleted=true
```

This works because deletion hides a server from discovery while preserving the historical record; the registry never permanently removes server metadata. The MCP Registry, which lives at `https://registry.modelcontextprotocol.io`, is currently in preview, so breaking changes or data resets may occur before general availability.